A host's `WorktreeCreate` hook, which creates the working folder for a Claude Desktop SSH remote session started with **Worktree** turned on, runs as the SSH user and outside the sandbox. Claude Desktop runs it by default from version 18.57950.1 when the host is Linux. Because of how the hook runs, administrators should check the hooks on their hosts before devices update to that version or a later one.